**Q: A colleague told me to pull our allowed hosts from `allowedEgressHosts` for the Claude Desktop older-servers checks. Our 3P config doesn't have that, only `coworkEgressAllowedHosts`. Are we missing a setting?**

You have the right setting under its earlier name. In Claude Desktop on third-party (3P), the list of allowed hosts is the `allowedEgressHosts` configuration setting, which was previously called `coworkEgressAllowedHosts`, so look for either name in your configuration. If you use the Enterprise Admin Console, the list is under **Organization settings > Desktop 3P > Capabilities > Allowed egress hosts**. Check the HTTPS and SSH servers on that list before January 4, 2027, together with the servers that your plugins' command-line tools connect to.